**Q: We have a contract-review skill that's only relevant to Legal. Can I keep it out of everyone else's view in Claude Enterprise?**

Yes. Bundle the skill into a plugin and assign the plugin to your Legal group, and only that group sees the skill. A plugin packages skills with other components, such as connectors and sub-agents, so that they install together. This works because distribution can attach to a group, even though the setting for whether members can create and use skills is organization-wide and sits above groups. Keep one limit in mind: a plugin can't give a member a connector or capability that their groups don't include, so it works only with what Legal's members already have.